`/workspace` and `/tmp` are the directories where a sandbox can write files in the anthropics/claude-quickstarts OpenShell demo for Claude Managed Agents. Both are executable as well as writable. The agent can write a program into either one and run it. Such a program stays under the same NVIDIA OpenShell policy, `policy.yaml`, that governs the rest of the sandbox.